**Locating research answers and their number check in Clinical Trial Forecast**

During its research phase, the Clinical Trial Forecast skill (anthropics/life-sciences repository) answers questions using the files a person provided and re-derives key numbers. A helper agent that needs those results has three file names to know. The number check is `qNN.check.json`, kept beside the answers. The answers themselves come in two forms: a Markdown file, `qNN.md`, and a JSON file at the path `research/iterNN/qNN.json`.